Calling the wait tool is not required of Claude while an async tool call is running on the Claude Messages API. The wait tool (`wait`) is meant for moments when Claude has nothing to do or say until a slow tool's result arrives. When it does have something to say, such as a report or an answer to the user, it can say so and end its turn. The work goes on, and your application sends the result in a new `user` message once it's ready.